**Looking for numbers in the wrong events**

A developer scans the `workflow_run` events of a Claude Managed Agents (beta) session for consumption figures and finds none. That is expected, since events of a dynamic workflow run don't carry them. The consumption is still counted: every model request made by the run adds to the session's usage and is charged against the session's budget. To get figures for the run, go one level down to its threads and read the `usage` that each of them reports.